`forceHotReloadPrompt` is an administrator option of Claude Code's `sec-default` plugin that keeps a question in front of the mods Claude writes. In bypass mode, and in auto mode while its classifier runs, those mods load with nobody asked, which would let model-written code run unasked on a managed machine. With the option on, the plugin asks about a session's dev-mods folder (`dev-mods/<session id>` under the config home) as a plugin in it loads, in any mode. Setting or clearing it mid-session takes effect at the next load that judges the plugin.